**Q: So I tried deleting some External Storage in the Claude API that was in `draining` status, and got a 400 back. Did anything actually happen, or was it simply rejected?**

Something may have happened. On `draining` storage, a 400 from the Delete External Storage endpoint can mean that your delete started a removal, and that removal can't be undone. To find out, get the storage and look at `status.removal_started`:

```
GET /v1/organizations/external_storage/{external_storage_id}
```

If `status.removal_started` is true, the removal has started, and you finish it by deleting the storage again later:

```
DELETE /v1/organizations/external_storage/{external_storage_id}
```

Treat a 400 on `draining` External Storage as a reason to check that field before assuming the storage was left as it was.